On auto-renewal clauses, the vendor-agreement-review skill in Anthropic's claude-for-legal repository names three state laws that it says have specific consumer/B2B notice requirements: "CA GBL §17600-17606", NY GBL §527-a and IL 815 ILCS 601. It adds that other states vary. The entry belongs to the skill's jurisdiction delta check, which sets a contract's governing law against the team's playbook positions, and it is tagged `[jurisdiction — verify]`.